Workspaces, introduced in the Anthropic API Console on September 10, 2024, provide what Anthropic describes as "an abstraction layer for your overall organization and individual API keys." The intended audience is developers who use Claude across different environments and across different use cases. Anthropic gives development, staging, and production as its examples of such environments.